`anthropic.messages.create` is the name of the OpenTelemetry span that the `anthropic` SDK emits when Python code calls `client.messages.create()`. The naming rule is `anthropic.` followed by the API method with dots, with `beta` removed. By that rule, the Managed Agents call `client.beta.sessions.events.send()` produces a span called `anthropic.sessions.events.send`. Span names are the same across Anthropic's official SDKs. Tracing is in beta, so names can change between versions.